A beta header opens access to experimental features and new model capabilities before they become part of the standard Claude API. `mid-conversation-output-config-2026-07-01` is one example. It enables per-message effort, which changes the effort level partway through a Messages API conversation on select models. In the Python SDK, the value is passed in the `betas` list of `client.beta.messages.create`:

```python
betas=["mid-conversation-output-config-2026-07-01"]
```

With Amazon Bedrock's InvokeModel API, this value goes in the request body's `anthropic_beta` array instead.